**Spotting inference boundaries and compaction in a Managed Agents session**

A developer debugging a Claude Managed Agents session may want to know when the model began working on a request and when it finished. The beginning of inference is reported as `span.model_request_start`, and its completion is reported as `span.model_request_end`. A separate question is whether the conversation context has been compacted along the way. The session answers that one with the event `agent.thread_context_compacted`.